**Which fields does a Safety Notice have, and where's the deadline?**

*I want to parse Anthropic's notices and display due dates.*

A Safety Notice is Anthropic's message about your Safety Cases or organization. In the beta Safety Cases API, part of the Compliance API, its fields are `type` (`compliance_review_notice`), `id` (for example `rvn_01Jt5Yw2MnQx8VbK4zRcHd6F`), `organization_id`, `case_ids`, `kind`, `created_at`, `message`, and `respond_by`. The deadline is in `respond_by`, with a value such as `"2026-11-30T18:42:07Z"`; it's `null` when the notice sets none, so handle that case in your display. If you read a Safety Notice file instead of the API object, expect the same fields with three differences: `type` and `organization_id` are absent, and `schema_version` is present.